# Budget memo: capture resolution for dashboard snapshots sent to Claude

**Question.** Should our monitoring tool send 4K snapshots, 1080p snapshots or something smaller?

**How the bill is built.** Claude divides an image into 28×28-pixel patches, called visual tokens, and cost equals that count times the model's input-token price. For an image that is not resized:

```python
import math

def visual_tokens(width, height):
    return math.ceil(width / 28) * math.ceil(height / 28)

visual_tokens(1920, 1080)  # 69 * 39 = 2691
```

Oversized images are normally downsized first, so apply the formula to the final dimensions. Claude 4.7 and later models use the high-resolution tier, and all other models use the standard tier.

| Snapshot | Standard tier | High-resolution tier |
| --- | --- | --- |
| 1920x1080 px | 1456x819 px, 1,560 tokens | unchanged, 2,691 tokens |
| 3840x2160 px | 1456x819 px, 1,560 tokens | 2576x1449 px, 4,784 tokens |

A standard-tier model ends up with identical dimensions from 4K and 1080p. A high-resolution model keeps more of the 4K image and charges for it.

**Reference prices per 1,000 images**

- Claude Opus 5.6 (high-resolution, $4 USD per million input tokens): about $19.14 USD at 3840x2160 px and about $5.18 USD at 1000x1000 px.
- Claude Haiku 4.5 (standard, $1 USD per million input tokens): about $1.30 USD at 1000x1000 px.

**Recommendation.** The extra fidelity benefits screenshot understanding, computer use and dense documents, and one image may consume up to roughly three times its standard-tier token count. Keep high resolution for dashboards packed with small labels. Downsample the simple status panels before sending, which controls token spend. Resizing ahead of upload also reduces latency and makes coordinate-based workflows simpler.